**Counting tokens before sending a Claude request from C#**

*Newcomer question: is there a way to find out how many input tokens my messages come to without asking Claude to answer them? I'm using the official .NET package.*

Yes, use the token counting call. In Anthropic's C# SDK it's `client.Messages.CountTokens`, which takes a `MessageCountTokensParams` holding the model and the messages:

```csharp
MessageTokensCount result = await client.Messages.CountTokens(new MessageCountTokensParams {
    Model = "claude-opus-5-6",
    Messages = [new UserMessageParam { Content = "Hello" }],
});
long tokens = result.InputTokens;
```

The awaited result is a `MessageTokensCount`, and the number you want is its `InputTokens` property, read here into a `long`. Note that the parameters class differs from `MessageCreateParams`, the one used for generating a reply.